**The `thread` parameter and zero data retention**

`thread`, the Messages API parameter that turns on message threads (beta header `message-threads-2026-08-12`), makes the Claude API keep a conversation on the server between requests. Message threads are not eligible for zero data retention (ZDR). The API keeps the thread in memory only, encrypts it under a server-managed key, and never writes it to durable storage. Deletion happens no more than 1 hour after the thread's last use. Other ZDR eligible features that the organization uses are not affected.